**Alternating between Mythos 5.2 and an Opus model**

Consider turns that alternate between Claude Mythos 5.2 and Claude Opus 5.6 on one shared history in one account. On the Opus turns, both models' thinking blocks are read. On the Mythos turns, the Opus reasoning is dropped, because no other model reads what Opus 5.6 writes. Claude Fable 5.2 behaves like Mythos 5.2 here. With Fable or Mythos at version 5.1 or 5, even the Opus 5.6 turns go without their reasoning. All of this follows from the model-switch rules of preserved thinking.